**Q: I assumed "Building with the Claude API" expects you to already have a key and know how to send requests. Is it too advanced for a beginner like me?**

The course teaches those steps itself. Its first module on Claude Academy, "Accessing Claude with the API", has a lesson on accessing the API, a lesson on getting an API key and a lesson on making a request. From there it goes on to multi-turn conversations, system prompts, temperature, response streaming and structured data. The module ends with "Quiz on accessing Claude with the API", so you can check those fundamentals before the course moves on to prompt evaluation.